`troubleshooting/build-errors.md` is the build errors guide of the zoom-meeting-sdk-windows skill, found in the partner-built Zoom plugin in anthropics/knowledge-work-plugins. It addresses dependency issues among the header files of the Zoom Windows Meeting SDK and gives the include order those headers require. The guide also covers MSBuild. In the skill's suggested path for newcomers, fixing build errors with this guide is the second step.